Arjun writes a small worker process that repeatedly asks the Claude API for something to do in one of his environments. His draft reads from the answer straight away, and the TypeScript compiler warns that the value may be missing.

The compiler is right. In the Anthropic TypeScript SDK, the beta method `client.beta.environments.work.poll` calls GET /v1/environments/{environment_id}/work/poll and returns `BetaSelfHostedWork | null`, so the result can be null. He needs a check before using it:

```ts
const work = await client.beta.environments.work.poll(environmentID, { ...params });
if (work !== null) {
  // work is a BetaSelfHostedWork here
}
```

The first argument is the environment's ID, followed by the request parameters. Inside the check, `work` has the type `BetaSelfHostedWork`, and the worker must also decide what to do when `poll` gives back null.